Tomorrow a solutions engineer has thirty minutes to walk a prospect through a product with dozens of features. She isn't sure what to show or how technical to get.

The call-types guide in the call-prep skill of the partner-built Common Room plugin treats this as a Demo call, with the goal of showing the product in the context of the prospect's specific needs. Its prep steps narrow her choices.

First, she notes which features the prospect has already explored and which competitors are in their stack. Second, she identifies the audience, either a technical evaluator or an economic buyer, and matches the depth of the demo accordingly. Third, she highlights 1-2 features chosen from the prospect's known activity. All three steps start from what is known about this particular prospect, which follows from the goal of fitting the demo to their needs.